**Q: I put someone in our Premium seat group only. Will Claude create their account?**

No, a seat group alone isn't enough. When group mappings are in use in Claude or Claude Console, every user must be in a role-based group to be provisioned an account. Seat-tier groups, such as one for Premium seats on a Team or seat-based Enterprise plan, are optional.

To map roles, open **User provisioning** with Just-in-time (JIT) or SCIM directory sync selected and toggle on **Enable group mappings**. Click "Add" next to each role and pick the matching Identity Provider (IdP) group from the dropdown. Put everyone who needs access into the appropriate groups before you save the mappings.